Using fast mode on a different primary model does not fully shield an application from the removal of fast mode for Claude Opus 4.8. Requests to `claude-opus-4-8` with `speed: "fast"` return an error, and a request can reach that model by falling back to it. Whether fallback runs server-side or in the SDK middleware, the place to verify `speed` is the Claude Opus 4.8 fallback entry.